**Q: I found analyst_note_synthetic.md in the knowledge wiki quickstart. Is that a real research note on the Squarespace deal that I can cite?**

No. The file `managed-agents/knowledge-wiki/example_data/analyst_note_synthetic.md` in the anthropics/claude-quickstarts repository opens with the label "[SYNTHETIC DOCUMENT — created for this demo, not a real research note]". It is example data for the knowledge wiki quickstart, whose worked example is M&A due diligence. The document is written as a flash note from a made-up firm called "Example Capital Research", dated May 14, 2024, and it comments on Permira's offer for Squarespace (SQSP). Its opinions belong to that invented firm, so treat it as demo material for building and querying the wiki and not as analyst research.